The place for `mcpResourceToContent(resource)`, a beta helper of the Anthropic TypeScript SDK, is the `content` array of a user message, beside a text block that holds the instruction. Its argument is a Model Context Protocol (MCP) resource returned by `readResource({ uri })` on a connected MCP client. For a value that the Claude API doesn't support, the helper throws `UnsupportedMCPValueError`.

```typescript
import { mcpResourceToContent } from "@anthropic-ai/sdk/helpers/beta/mcp";

const resource = await mcpClient.readResource({ uri: "file:///path/to/doc.txt" });
await anthropic.beta.messages.create({
  model: "claude-opus-5-6",
  max_tokens: 1024,
  messages: [
    {
      role: "user",
      content: [
        mcpResourceToContent(resource),
        { type: "text", text: "Summarize this document" }
      ]
    }
  ]
});
```